Six skills cover six ngrok jobs in one Claude marketplace plugin. Putting a local service on the public internet falls to expose-localhost, and explaining ngrok's traffic model falls to ngrok-engine. Authentication is handled by ngrok-setup, while ngrok-surfaces applies endpoints on the surface the user works in. Isolated per-workload endpoints come from provision-sandbox-access, and inbound webhooks are handled by receive-webhooks. The plugin that bundles all six is Ngrok Agent Skills.